**Which tool name to match when handling calls in a Claude Code mod**

Handling calls to a tool that a Claude Code mod added means filtering a `tool.call` hook to that tool, and the filter uses a longer name than the one passed to `$.tool.register`. Claude sees the tool with a prefix built from `mcp__`, then the plugin's name, then two underscores. A plugin named `my-mod` that registers `ticket` thus exposes `mcp__my-mod__ticket`, and that string goes in the matcher's `tool` field. A minimal JavaScript handler:

```javascript
on('tool.call', { tool: 'mcp__my-mod__ticket' }, async ($, e) => {
  return { result: 'Ticket ' + e.id }
})
```